No SVG is written in the TRES Finance plugin's `tres-tx-story` skill until three preparations are complete. Claude must first prepare the text of every arrow label, then count the arrows and work out the height of the SVG, and then set the Y position of each arrow. Only after this pre-render checklist does the Claude Code skill draw the asset-flow diagram, which it delivers as inline SVG inside an HTML widget through the Visualizer tool, `show_widget`.